Doppel's automated evaluation suite tests each newly shipped model, usually within a day. It runs the model against the company's golden datasets, which hold labeled examples, and against its holdout set, which models are never tuned on. The suite then compares the newcomer's accuracy and cost with those of the model currently in use. According to Anthropic's case study on Doppel, the decision to switch rests with the machine learning engineer who owns that problem area.